A marketing agency's IT developer wants a catalog of the add-ons and integrations that staff use with Claude Enterprise. Her current method is a quarterly survey that half the office ignores.

A Compliance Access Key with the scope `read:compliance_org_data` does more than read organization metadata in the Compliance API. Through the Admin API, it also reads the organization's plugins and plugin marketplaces, members' personal plugins and their files included. It further reads the organization's connectors and members' connector requests (in beta).

An owner creates the key in claude.ai with that scope selected, and the catalog job sends its plugin and connector reads to the Admin API.

The results identify members. They carry user IDs, and some include names and email addresses, so a key with this scope exposes more than organization-level facts.